Specific contraception requirements, such as licensed hormonal or barrier methods, belong in a protocol whenever eligibility depends on reproductive status. Pregnancy, lactation and reproductive potential are all examples of such status. This instruction is one of the guidelines for developing inclusion and exclusion criteria in the NIH/FDA clinical trial protocol template, an asset of the clinical-trial-protocol skill in the anthropics/healthcare repository on GitHub.